**A block with type `compaction` showed up in a Claude response. What is it, and what happens if I send it back?**

That block holds the summary written by threshold compaction, the beta Messages API feature enabled by the `compact_20260112` edit and the `compact-2026-01-12` header. It appears when the conversation's input tokens reach the trigger threshold (150,000 by default) and the API summarizes the conversation within that request.

Sending it back is exactly what you should do. When a later request includes the `compaction` block, the API automatically drops all content blocks that come before it and continues the conversation from the summary. To include it, append the full response content to your messages as the assistant turn rather than filtering it out.